A technical writer reading about Anthropic's command-line tool spots a paragraph that she thinks would confuse a newcomer. She wants to know where the official text lives and how to propose better wording.

The tool is `ant`, the official CLI for the Claude Platform, developed in the GitHub repository anthropics/anthropic-cli. According to that repository's CONTRIBUTING.md file, the documentation for the CLI lives at platform.claude.com/docs/en/api/sdks/cli. The same file gives the route for feedback in one sentence: "To suggest changes, open an issue."

Her next step is therefore to open an issue. In it she can identify the confusing passage at platform.claude.com/docs/en/api/sdks/cli and describe the change that she suggests.